Some addresses of yours may sit outside the private ranges and still need to be off limits to agent sandboxes, with the cluster's Kubernetes API endpoint as an example. When Claude Managed Agents (beta) sessions run through the `cma-sandboxes` Helm chart, private ranges are covered by the chart's own blocking, but these other addresses have to be named by you. An entry such as `203.0.113.10/32` goes in the values file under `egress.clusterCIDRs`.